`./workshop breakout account-intelligence` is the command that runs the Account Intelligence breakout in Anthropic's `anthropics/agent-sdk-workshop` repository. That breakout is the exercise in which participants build an agent that reviews a customer account and briefs an account executive before a renewal call.

```bash
./workshop breakout account-intelligence
```